**Handing back a borrowed computer**

An intern's loaner desktop goes back to the equipment pool on Friday. It ran a trial of a warehouse stock-count agent on the self-hosted Claude Managed Agents Docker Compose stack, and he wants nothing from the trial left behind. Stopping the stack normally keeps the data, so a permanent erase takes two commands: the database goes first, then the session volumes.

```bash
docker compose down --remove-orphans -v
docker volume rm $(docker volume ls -q --filter label=cma-server.project=cma-server)
```

Together they permanently remove the agents, the sessions and the sessions' files.

The commands assume the default Compose project name. If the intern chose his own, say `stockcount`, he exports it as `COMPOSE_PROJECT_NAME` and changes the filter to `label=cma-server.project=stockcount`. Skipping either change means the commands can delete the data of a different stack.